**What did the Syracuse staff member mean by "I can now make my vision happen"?**

The remark appears in Anthropic's case study on Syracuse University, which gave Claude to every student, faculty member and staff member in October 2025. An unnamed staff member said, "I can now make my vision happen," and was describing the ability to convey an idea directly rather than waiting for an IT team to implement it. The case study places the comment among its examples of Claude tools spreading faster than expected at the university, next to the account of a budget planning officer whose hours of work had dropped to minutes.